A restaurant-supply ordering bot has a small Python report that crashes with a division-by-zero error on quiet days, when customers only chat and Claude looks nothing up. The report is meant to show whether Claude requests several supplier prices per reply, a behavior called parallel tool use.

This version handles the empty case. It works on the Message objects that the Python SDK's `client.messages.create` returned during the run:

```python
tool_call_messages = [
    msg for msg in messages if any(block.type == "tool_use" for block in msg.content)
]
total_tool_calls = sum(
    len([block for block in msg.content if block.type == "tool_use"])
    for msg in tool_call_messages
)
avg_tools_per_message = (
    total_tool_calls / len(tool_call_messages) if tool_call_messages else 0.0
)
```

`tool_call_messages` keeps only responses with a `tool_use` block, `total_tool_calls` adds those blocks up, and the conditional yields `0.0` when the list is empty. On runs that did use tools, the average should exceed 1.0 if parallel calls are working.